Five tools cover translation, job handling and credit balance in one Claude marketplace plugin. The translation tools are `translate_text` and `translate_files_with_verification`. The two named for jobs are `check_job_status` and `download_job`, and the remaining one is `get_credit_balance_information`. Together they are the tool set of LILT, the plugin for Claude that offers translation by customized AI or with human verification.